A graduate student's lab server is reachable only through a gateway machine and with a particular key file. He wants Claude Code running on the server, driven from Claude Desktop on his Mac, but the **SSH host** field accepts an `ssh` command only if it sets nothing beyond a port, a user, or a key file. His `-J` option doesn't fit.

For this kind of SSH session, the settings belong in a `Host` entry in `~/.ssh/config`:

```
Host devbox
    IdentityFile ~/.ssh/id_ed25519
    ProxyJump gateway.example.com
```

He then types `devbox` in the **SSH host** field, and Desktop connects with that entry's settings. `CertificateFile` and `ProxyCommand` are honored the same way, and Kerberos sign-in works once it's turned on for that machine in the SSH config. On Windows, Desktop's built-in SSH client may be in use, and `ProxyJump`, Kerberos, and `CertificateFile` then call for Microsoft's OpenSSH client.